"Write microcopy for our checkout flow error states" is a request for UX writing, here the text for the error states of a checkout flow. This prompt appears as the UX Writing example on the Claude Marketplace listing of the Design plugin for Claude, which names UX writing as one of its uses.